**Telling Claude from C# that a tool is still running**

A C# application whose custom tool needs several minutes can report "not finished yet" to Claude and send the real output afterward, using async tools on the Messages API. The first `ToolResultBlockParam` for that call carries `Status = ToolResultBlockParamStatus.Running`.

When Claude has nothing left to do but wait, it calls a tool that the application declares. With a longest single wait of 600 seconds, that declaration is `new WaitTool20261101 { MaxWaitSeconds = 600 }`, placed in the request's `List<ToolUnion>`. For a client that makes up to 10 retries, the Claude C# SDK form is:

```csharp
AnthropicClient client = new() { MaxRetries = 10 };
```